On Monday morning, Ingrid notices that a colleague has become an administrator of the company's Claude organization, and nobody remembers making the change. She assumes there is no trail because no one ever turned on extra logging.

Her Claude organization's audit logs cover this. In an Enterprise Admin Console deployment of Claude Desktop, Anthropic stores audit logs whether or not the **Compliance API** switch is on. They hold events such as Claude sign-ins and sign-outs, invitations, role changes, and group changes, and they can be exported.

An event can include details such as the names and email addresses of the people involved, plus the IP address, device ID, and user agent of the person who acted. The Compliance API's Activity Feed is a different record, and it covers only events that happen while that switch is on.